**Q: Swapping my intro sentence for a screenshot didn't get rid of `` `tool_result` blocks must come before other content ``. Wasn't the text the problem? This is the Claude Messages API with async tools.**

The position was the problem, and the screenshot took over the same position. For this error, "other content" covers text blocks and image blocks alike. Either kind triggers the 400 `invalid_request_error` when it sits ahead of a late result, meaning a `tool_result` sent for an async call after its first, running result.

```text
text,  tool_result   -> rejected
image, tool_result   -> rejected
```

You can keep the sentence, the screenshot, or both. Move the message's `tool_result` blocks to the front and let the text and image follow them.